**Do I write the Anthropic token exchange and refresh loop myself?**

*Our AKS services are polyglot and already know how to fetch an Entra token. How much of the Claude API federation is left to us?*

The Anthropic SDK does the exchange at `POST /v1/oauth/token` and runs the refresh loop once you supply the Entra token through its identity option. The name depends on the language:

| SDK | Option |
|---|---|
| Python | `identity_token_provider` |
| TypeScript | `identityTokenProvider` |
| PHP | `identityProvider` |
| C# | `IdentityTokenProvider` |
| Go | `option.WithFederationTokenProvider()` |
| Java | `IdentityTokenConfig` |
| Rust | `.identity_token()` |

Where the option accepts a token provider, the SDK calls that provider again for every refresh. Your remaining job with Entra Workload Identity is the first hop: getting the Entra access token.